**`bedrock-runtime` and `bedrock-mantle` both work with user profiles**

`bedrock-runtime`, called Claude on Amazon Bedrock, supports user profiles through three routes: the Messages API, `InvokeModel` and `Converse`. Streaming is covered too. `bedrock-mantle`, called Claude in Amazon Bedrock, supports user profiles as well. A user profile's ID attributes a request to an end customer and travels in the request body on Bedrock. Requests to Claude Opus 4.1 and batch inference jobs should not include it.